**Q: An `anthropic_access` event arrived from Claude's Compliance API, but Azure Monitor has no matching decryption for our key at that time. Is one of the logs wrong?**

Both can be correct. With customer-managed encryption keys (CMEK), your cloud KMS audit log, whether CloudTrail, Cloud Audit Logs, or Azure Monitor, records Anthropic's use of your key. It is not a per-read record, though. Keys are cached for short periods during operation, so a single human read does not necessarily produce its own KMS decryption entry. The `anthropic_access` event belongs to Access Transparency, which records each human view of your covered content by Anthropic personnel, and it can stand without a distinct decryption line beside it.